admin.claude.com is one origin of keys with wide delete reach in the Claude Compliance API. A key created there can delete projects in the new projects experience in any organization under your parent organization. Most older keys that work across all organizations have the same reach, though not every one does. That reach is no guarantee of success: an organization's compliance settings can still refuse the delete with a 403 `permission_error`.